"Trustworthy enough to run your business on" is the standard that one Claude marketplace listing sets for the answers its plugin produces. The listing rests this claim on three foundations that it says ground every answer: governed definitions, enterprise data and visible sources. The plugin it describes is WisdomAI, presented there as the enterprise data harness inside Claude.